Nobody on a team running a Claude-powered spreadsheet-formula repair tool dares remove the "reason through these five stages first" block at the top of the prompt. It might be holding quality up, or it might be doing nothing.

A two-cell ablation answers this cheaply. A cell is one configuration run on the eval. The first cell uses the cleaned opener, and the second uses the cleaned opener plus the suspect block. Comparing cost and quality between them shows whether the block is load-bearing.

In one measured case involving a forced-reasoning ritual, the two cells landed within 2% on cost and tied exactly on the held quality gate. The ritual was dead weight at the scale the test could detect. A partial-credit diagnostic did move in that case, so the team should state which metric tied when it reports its own result.